**A conversation about the architecture of Claude for commerce**

*Two engineers discuss Anthropic's open-source blueprint for a customer-facing shopping agent and an operator-facing merchant agent.*

**Priya:** The merchant agent covers a lot of ground. How is that organized?

**Tomas:** The design is a single agent with skills. The merchant agent has five: performance insights, inventory and operations, catalog and listings, pricing and promotions, and marketing campaigns.

**Priya:** What would an operator get from it?

**Tomas:** A daily digest that flags low stock, slow movers and order exceptions. Better listing content and catalog fixes, drawn from material the operator supplies. Campaign drafts that include audiences, placements and budget.

**Priya:** Does the shopping agent put all of its instructions in skills?

**Tomas:** No. It splits them by frequency. Grounding, presentation, and cart and checkout semantics come up on most turns, so those rules are in the system prompt. The five skills load when they are needed: customer care, purchase research, search and discovery, planning toward a goal, and memory and personalization.

**Priya:** Is this tied to one way of running Claude?

**Tomas:** Both agents are implemented on the Messages API, again on the Claude Agent SDK, and again on Claude Managed Agents. A Claude Code plugin comes with the blueprint too, and it scaffolds the same design against our own systems.

**Priya:** Where is the reasoning written up?

**Tomas:** In the engineering post "A guide to the anatomy of effective commerce agents". Besides the single-agent-with-skills idea, it covers UI components as tools, harness-enforced safety, prompt caching, memory and evals.